On a Tuesday afternoon, a product manager at a logistics startup looks at her browser and counts eleven open tabs, two API directories, and half-read documentation for three shipping providers. She still has not decided which service her team should use.

The Jentic listing in the Claude marketplace describes this routine almost word for word: "Finding the right API usually means a dozen tabs, a few directories, and an afternoon reading docs." The listing then claims, "Jentic turns that into one question." That promise is Jentic's own. The way it works, according to the listing, is that she describes her shipping need in plain language inside Claude, Jentic searches more than 10,000 APIs, and the matching ones come back with their endpoints, auth and rate limits.